`suggest_time` is a scheduling tool that the chain-seams guide in Anthropic's Small Business plugin singles out with a warning. According to the guide, the tool can return a day as available when that day has a real conflict on it. Anything that trusts the answer would propose a slot, or book one, straight over an existing meeting. The business owner would not find out until they had double-booked themselves.